# Symptom index: files on a self-hosted Claude Managed Agents Docker Compose stack

The entries below apply to the Files API, which is in preview on self-hosted Claude Managed Agents servers. The file store is the bucket or directory that holds file contents.

**The server log says `the file store failed its check`.** The store isn't ready. Read the `error` field on that same line for the cause. A healthy start logs `the file store works: the server wrote, read and deleted an object`.

**The server log has neither message.** Read the logs to check that the server started at all.

**The sandbox log lacks the expected line.** After the restart that turns on the Files API, `docker compose logs sandbox` should show `sessions get their files under /mnt/session`. Leave clients stopped until that line appears and the store test has passed.

**Model calls use an unexpected key or endpoint.** Check the terminal that ran Compose. Values of `ANTHROPIC_BASE_URL`, `ANTHROPIC_API_KEY` and `ANTHROPIC_AUTH_TOKEN` set there reach the server and are used for model calls. Run `unset ANTHROPIC_BASE_URL ANTHROPIC_API_KEY ANTHROPIC_AUTH_TOKEN` in that terminal before Compose commands.

**The agent can't save changes to an attached file.** This is expected. Files attached as session resources appear under `/mnt/session/uploads`, which is read-only. Results belong under `/mnt/session/outputs`, a directory that the server tells the agent about and whose files clients can download.

**A client can't download a file that it uploaded.** This is also expected. Clients can upload, list and delete files and read their metadata, but an upload can't be downloaded. The agent still sees it: when a message uses the file in an `image` or `document` block, the server includes it in the session's model requests.